**So my bot needs to remember earlier turns, and ideally pick the conversation back up after a restart. Do I re-send the history each time with the Claude Agent SDK?**

There is no need to re-send history. For an in-memory multi-turn conversation in Python, keep one `ClaudeSDKClient` open and call `.query()` again. That conversation ends when your process does. To survive restarts, save the `session_id` from the final `ResultMessage` and pass `resume=session_id` on the next run:

```python
from dataclasses import replace

async with ClaudeSDKClient(options=expense_options) as client:
    await client.query("Lunch with Acme, $47")
    turn1 = [m async for m in client.receive_response()]
session_id = turn1[-1].session_id

resume_opts = replace(expense_options, resume=session_id)
async with ClaudeSDKClient(options=resume_opts) as client:
    await client.query("What about $90?")
    turn2 = [m async for m in client.receive_response()]
```

`expense_options` is your `ClaudeAgentOptions`. The transcript is stored on the local filesystem, not on Anthropic's servers, so it lasts across restarts but not across machines.